**Q: So the privacy-legal plugin compares a new feature against our published privacy promises every time it writes a PIA?**

That's correct. The pia-generation skill in Anthropic's claude-for-legal repository says every Privacy Impact Assessment (PIA) should be cross-checked against the privacy policy commitments in the plugin's config CLAUDE.md, with every mismatch flagged, because either the policy or the processing has to change before launch.

It lists three common kinds of drift. A feature may collect data that the policy doesn't list. A feature may share with an ad partner while the policy says "we don't sell data," which might be a sale under the CCPA. Or a feature may keep data post-deletion although the policy says retention lasts "as long as your account is active."